Tomás runs the platform for a game studio with two teams, and he wants to see only the trace exports that apply to those teams' workspaces. The `workspace_ids` argument of the `anthropic_beta_telemetry_destinations` data source, in the public beta Anthropic Terraform provider, filters the list this way. It returns only destinations that cover at least one of the listed workspaces, whose IDs look like `wrkspc_...`.

```hcl
data "anthropic_beta_telemetry_destinations" "teams" {
  workspace_ids = ["wrkspc_...", "wrkspc_..."]
}
```

He can send at most 100 IDs, and they go to the API as `workspace_ids[]`. An empty list matches nothing, so if his list of IDs ends up empty, he gets no destinations back. Destinations in either state, enabled or disabled, can match, so a result in the list is not necessarily receiving deliveries.